**Helm and Docker Compose side by side: correcting MCP tunnel values**

Both install methods for a Claude Enterprise MCP tunnel follow the same order when a stored domain or ID is wrong, but they keep their settings and tokens in different places. Research preview tunnels need release 3.0.0 or later for these steps.

| | Helm | Docker Compose |
|---|---|---|
| Default context | `values.yaml`, name `mcp-tunnel` | The install's deployment directory |
| Domain | `tunnel.domain` | `TUNNEL_DOMAIN` in the first host's `.env` |
| ID | `tunnel.id` | `TUNNEL_ID` in the first host's `.env` |
| Connect token | Secret named in `tunnel.connectTokenSecret` | File `data/connect-token` |

Installs managed by Argo CD or `kubectl apply` (including Kustomize) belong in the Helm column wherever their tool lacks its own instructions, and an install with a different name substitutes it for `mcp-tunnel`. Take the values from the correct tunnel's page, and leave the edit undeployed until credentials are settled.

When the install's connect token isn't on the correct tunnel's page, a new one is stored. Helm creates a fresh Secret. Record the old Secret's name, run this, and point `tunnel.connectTokenSecret` at the name `kubectl` prints:

```bash
(
  printf 'Connect token: '; read -rs TOKEN; echo
  [ -n "$TOKEN" ] && printf %s "$TOKEN" |
    kubectl -n mcp-tunnel create secret generic "tunnel-connect-$(date +%Y%m%d%H%M)" \
      --from-file=connect-token=/dev/stdin
)
```

Docker Compose writes a file with mode `0400`, owner `65532` and group `65532`:

```bash
(
  sudo -v && printf 'Connect token: ' && read -rs TOKEN; echo
  [ -n "$TOKEN" ] && printf %s "$TOKEN" |
    sudo install -m 0400 -o 65532 -g 65532 /dev/stdin data/connect-token &&
    sudo ls -l data/connect-token
)
```

A good write shows the current time and a nonzero size in the listing. An added host waits for a later deployment step before it stores a token.